**In my chat app on Claude Managed Agents, users want to ask follow-ups while the agent runs a long build. Is there some kind of background mode for tool calls?**

The feature is called async tools. With it on, the agent keeps working and responds to messages while its tool calls run. Turn it on when you create the session by setting `async_tools` to this object:

```json
{"type": "enabled"}
```

The field is `asyncTools` in Java and PHP and `AsyncTools` in C# and Go. Plan for client work too, because async tools change how your client answers tool calls. Read up on async tools in Claude Managed Agents before enabling them in your app. Managed Agents is in beta.